**Reading an inherited codebase: from client class to platform**

Suppose you take over a TypeScript repository that calls Claude and you need to learn where its requests go. The client class names answer the question, because the Anthropic TypeScript SDK supports each cloud platform through a separate npm package that provides its own client. The supported platforms, apart from the direct Claude API, are Amazon Bedrock, Claude Platform on AWS (beta), Claude Models on Google Cloud (Google managed), Claude Models on Google Cloud (Anthropic managed, with a beta client) and Microsoft Foundry.

A search of this repository turns up four classes.

- **`AnthropicFoundry`** means Microsoft Foundry. It comes from `@anthropic-ai/foundry-sdk`.
- **`AnthropicVertex`** means Claude Models on Google Cloud, specifically the Google managed offering. Its package is `@anthropic-ai/vertex-sdk`.
- **`AnthropicBedrockMantle`** means Amazon Bedrock through the `bedrock-mantle` endpoint.
- **`AnthropicBedrock`** also means Amazon Bedrock, but through the `InvokeModel` API on the `bedrock-runtime` endpoint.

Four classes map to only three packages, since both Bedrock clients ship in `@anthropic-ai/bedrock-sdk`. Seeing that package in the dependency list tells you that the project uses Bedrock, but only the class name in the code reveals which endpoint is in use.

To reinstall what this repository needs:

```bash
npm install @anthropic-ai/foundry-sdk
npm install @anthropic-ai/vertex-sdk
npm install @anthropic-ai/bedrock-sdk
```

The absence of `AnthropicAws` and `AnthropicGoogleCloud` from the search results is informative as well. Those are the clients for Claude Platform on AWS and for the Anthropic managed Google Cloud offering, so this code targets neither platform with its dedicated client.